**How many Agent Skills fit in one Claude API call?**

*Our app has built up a library of about thirty custom Skills, and I'd love to just attach them all every time. Is there a cap per request?*

There is a cap, and thirty is over it. One Messages API request can carry up to 20 Agent Skills in its `container` parameter, where each Skill is one entry in the `skills` list with a `type`, a `skill_id`, and optionally a `version`. With a library of thirty, pick no more than 20 for any given call. The request also needs the code execution tool in its `tools` array, because Skills run in the code execution environment.